Once a year and again when the study is completed, a financial disclosure form is filled out and sent to the trial's sponsor; the duty to disclose financial interests covers every investigator and sub-investigator. The sponsor holds the records, and they reach FDA together with the marketing application. For this process, Anthropic's clinical-trial-protocol skill, whose output is a preliminary protocol, cites 21 CFR Part 54, titled Financial Disclosure by Clinical Investigators.